Enterprise Frontier Safeguards (EFS) sets a condition on testing for companies that offer it to their customers on Claude Platform. Test requests should be sent only after Anthropic approves the company's first user profile. Two routes lead to that approval: onboarding the first customer, or using one user profile for the whole application.